**Limiting turns while loading a plugin**

*Porting a Claude Agent SDK script from TypeScript to Python. I figured I could keep `maxTurns: 3` spelled the same next to my plugin list. Right?*

The spelling changes between languages. The option for the maximum number of turns is `maxTurns` in the TypeScript `options` object and `max_turns` in Python's `ClaudeAgentOptions`. In both SDKs it can be set alongside `plugins`.

TypeScript, inside the argument to `query()`:

```typescript
options: {
  plugins: [{ type: "local", path: "./my-plugin" }],
  maxTurns: 3
}
```

Python:

```python
options = ClaudeAgentOptions(
    plugins=[{"type": "local", "path": "./my-plugin"}],
    max_turns=3,
)
```

The value 3 is only an example. The `plugins` option keeps its name in both languages, and each entry still has `type` and `path`.